Elena manages a company-provided inventory server for warehouse developers. She blocked its delete tool, required a prompt for updates, and marked lookups as allowed. Developers report that lookups still prompt them on their laptops.

In Claude Desktop on 3P, these choices are per-tool `toolPolicy` values on a server entry in `managedMcpServers`. For Code sessions they become managed policy on names of the form `mcp__<server>__<tool>`: `blocked` becomes a `permissions.deny` rule and `ask` becomes a `permissions.ask` rule. In local Code sessions and Code sessions on an SSH host, `allow` doesn't pre-approve the tool, which explains the prompts.

The key also sets `strictPluginOnlyCustomization` to `["mcp"]` if at least one entry isn't `policy-only`, so sessions don't load MCP servers that users define on Claude Code's side. A separately deployed Claude Code policy can replace this policy.